The attribution line `system[i] changed at char N`, printed by the `prefix_diff.py` diagnostic script, means a harness regenerated its Claude API system prompt with content that varies per request, such as an account line, flags or memory files. That is the `system_rerendered` break of preserved thinking, whose prefix check requires the conversation ahead of a replayed `thinking` block to stay the same. Look first for time or environment reads close to prompt builders, and for templates that render on every call. To fix it, render the prompt once, save those bytes with the conversation, and replay them.